Yuki runs an internal catalog of Claude Code plugins on a server that accepts only tokens that expire quickly. A fixed token in a config file would stop working, so she needs a fresh one produced at download time.

Claude Code 2.1.238 added `headersHelper` for plugin marketplaces. Set on a url marketplace or on a catalog entry, it runs a command that mints HTTP headers, such as a short-lived token, for catalog fetches and same-origin archive fetches.

A catalog entry's `headersHelper` has conditions. It runs only when someone installs or updates that plugin, and only after its command is shown. `claude plugin install` and `claude plugin update` ask `[y/N]`, and passing `-y` skips the question. Yuki's colleagues therefore see her token command when they install or update the plugin, before it runs.